Priya is wiring her company's internal reporting service to pull token counts for the whole organization. Her HTTP client wants every request header declared in a typed schema up front, so she needs to know which ones to model and what shape each has.

The call she needs is the Claude API's Get Token Usage By Dimension endpoint, `GET /v1/organizations/analytics/usage`. It lists two request headers. `anthropic-beta` is an array of beta values, so her schema should hold a list there instead of a single string. `anthropic-version` is a string and is marked optional, while `anthropic-beta` carries no such marking.

The endpoint is in beta and needs an API key with the `read:analytics` scope or an Admin API key. Organizations with HIPAA readiness enabled cannot use it, and their requests return a 400 error.